A report built on the Claude Compliance API Activity Feed may show blanks where file names, project document names, or artifact titles once appeared, in old rows as well as new ones. The cause was a change on September 24, 2026, that left `filename` and `title` empty or omitted on those activities, including earlier ones. Recovering the text meant a lookup by the ID on the activity, which required a Compliance Access Key scoped to `read:compliance_user_data`.